**`first_user_turn` as the lead's orchestration plan**

`first_user_turn` is the `run_agent` argument that carries an agent's opening instruction in the Claude Cookbook recipe "Async multi-agent orchestration" (June 2026, Python SDK). For the lead in the async subagents pattern, it spells out the whole sequence in ordinary English, and the lead then makes the matching tool calls.

```python
first_user_turn=(
    "Spawn three helper agents. Instruct each to sleep a different number of seconds "
    "(1, 2, 3), report back to you 'done, slept Ns', then wait for your further "
    "instructions. After that, check that they're running, collect all three reports, "
    "then dismiss all three helpers. Finish with a one-line summary."
)
```